Recovery from a ramp limit error on the Claude API takes three steps. The error is a 429 returned when an organization's token usage on a model grows too fast. First, wait at least as many seconds as the `retry-after` header gives before retrying. Second, hold traffic at a level where requests succeed. Third, increase traffic by at most one step per minute, where the step is the margin allowed above recent peak usage. The error message usually states the step.